**Q: I deployed the fast variant of Claude Opus 5.5 in Microsoft Foundry. What's left to do on my self-hosted Claude Managed Agents server, and do agents still set `speed`?**

First confirm that the `claude-opus-5-5-fast` model is deployed under exactly that name. Then add its ID to your YAML settings file and apply the change:

```yaml
models:
  settings:
    claude-opus-5-5-fast: {}
```

Finally, set each agent's model to `claude-opus-5-5-fast` and leave out `speed` (`Speed` in C# and Go). With the `foundry` provider, fast mode is a separate model, so every request to it runs in fast mode and costs more than the standard price.